For a university lecture on automated code review, an instructor is preparing a slide about the Claude Security plugin for Claude Code. The slide mentions the catalog of software weaknesses that the plugin draws on, and he wants to credit the right owner for the name and copy the copyright line without a mistake.

The plugin's third-party notices give both. CWE, short for Common Weakness Enumeration, is a trademark of The MITRE Corporation, and the notices write it as CWE™ in their heading. They also reproduce MITRE's copyright designation, which reads:

> Copyright © 2006–2026, The MITRE Corporation.

That line is there because the CWE Terms of Use authorize a copy on the condition that it reproduces MITRE's copyright designation and the license. The instructor credits The MITRE Corporation and keeps the years 2006–2026 exactly as written.